**I want to send Claude Code traffic and claude.ai traffic to different rule sets. Which field, and how far can I lean on it?**

Use `source.application`. In Inference hooks, a Claude Enterprise feature, it names the Claude product, with common values `claude-ai`, `claude-code`, and `cowork`. Its sibling `source.client` names the kind of app: `"mobile"`, `"desktop"`, `"web"`, `"cli"`, or `"ide"`, or `null` or absent.

```json
"source": { "application": "claude-code", "client": "cli" }
```

Both are advisory routing metadata and not a trust boundary. They can depend on what the app reports about itself, and Anthropic doesn't verify that. Your AI security server shouldn't rest a security-critical decision on them alone, so check that neither rule set becomes an easy way around the other.